**I'm filling in a lookup table for our model router. For which Claude models should "retains thinking across turns" be true by default?**

Mark it true for these, grouped by family:

- Claude Fable 5.2, 5.1 and 5
- Claude Mythos 5.2, 5.1, 5 and Claude Mythos Preview
- Claude Opus 5.6, 5.5, 5, 4.8, 4.7, 4.6 and 4.5
- Claude Sonnet 5.6, 5.5, 5 and 4.6
- Claude Haiku 5.5

When you send thinking blocks back to the Claude API, each of these models keeps thinking from all earlier turns in its context. The flag describes a default only: thinking block clearing can change it, and a block can still be dropped after a model switch or an edit to the history.